**Worked example: exporting three projects' cloud sessions with the Compliance API**

An engineer wants the remote sessions (those running in the cloud) of projects A, B and C from `GET /v1/compliance/apps/sessions/remote`, followed by a daily check for new activity.

The first request sends one `organization_ids[]` value and all three IDs in `project_ids[]`. It returns a 400 saying `project_ids[] does not take this kind of project yet.` Project C is a classic project, and the filter accepts only projects from the new projects experience. For C, the engineer lists without the filter and keeps the sessions whose `claude_project_id` equals C's ID.

Projects A and B fail next, with `The projects in project_ids[] have too many sessions to list by project.` A has 3,200 sessions and B has 2,400. Their total of 5,600 is over the 5,000-session limit, which applies to the named projects combined. One request per project stays under it. Unfiltered listing with `claude_project_id` matching would also have avoided the error, but the engineer prefers the filter because the unfiltered list omits some sessions. The export notes record that gap for project C.

For the daily check, the engineer adds `order_by=updated_at` to the per-project request and gets another 400 `invalid_request_error`. That ordering needs `updated_at.gte` or `updated_at.gt` and tolerates no filter besides `organization_ids[]`. The corrected poll is:

```text
GET /v1/compliance/apps/sessions/remote?order_by=updated_at&updated_at.gte=YESTERDAY_RFC3339&organization_ids[]=ORG_ID
```

Yesterday's timestamp satisfies the rule that the first-page bound be no more than 30 days old. Sessions from further back are read through the default order, `order_by=created_at`.